**Is an MCP tool's picture returned as a link I download, or inline? I need to save it to disk.**

It comes inline, as base64 data. With the Claude Messages API's MCP connector (beta) and the `mcp-client-2026-11-21` header, each image from a Model Context Protocol (MCP) tool is an `image` block inside the `content` array of the `mcp_tool_result` block. It may sit beside `text` blocks:

```json
{
  "type": "mcp_tool_result",
  "tool_use_id": "mcptoolu_014Q35RayjACSWkSj4X2yov1",
  "is_error": false,
  "content": [
    {"type": "text", "text": "Revenue by quarter"},
    {
      "type": "image",
      "source": {"type": "base64", "media_type": "image/png", "data": "..."}
    }
  ]
}
```

Locate the result by its `type`, not by its position. The response can open with `mcp_tool_listing` blocks, which record the tool list of each server the API asked.